Sometimes an MCP server needs only a user's approval and no values at all. Form mode elicitation in the 2026-07-28 Model Context Protocol specification handles this case with a schema that defines no fields. When the user accepts, the result has an empty `content` object, `"content": {}`. The server gets this behavior by setting `"properties": {}` inside `requestedSchema`:

```json
"params": {
  "mode": "form",
  "message": "Please confirm that you want to continue",
  "requestedSchema": {
    "type": "object",
    "properties": {}
  }
}
```